The Richpanel AI connector for Claude includes eleven tools for lookup and analytics on the Richpanel helpdesk, out of 21 tools in total:

```
get_conversation
get_customer_by_email_or_phone
get_user
get_available_metrics
query_analytics
list_ai_closure_candidates
list_conversations
list_tags
list_teams
list_users
search_conversations_by_customer
```

Four names begin with `get_` and five with `list_`. The other two are `query_analytics` and `search_conversations_by_customer`.